**The list of your connectors**

The list of your connectors at https://claude.ai/customize/connectors/yours shows whether a newly added custom connector, an MCP server added to Claude by URL, is connected. The connector should be in that list after it has been added. If its entry shows **Connect** or **Reconnect**, sign-in didn't finish, and the developer has a connection failure to debug.